The `PlainTextSource` constructor in the Claude API C# SDK receives the document's text as its argument. The resulting object is assigned to `Source` on a `DocumentBlockParam`, the content block that sends a document to Claude. That block also has a `Title` property, which holds a name for the document such as `"My Document"`.

```csharp
new DocumentBlockParam
{
    Source = new PlainTextSource("The grass is green. The sky is blue."),
    Title = "My Document",
},
```